# Preflight checklist before tagging projects in bulk

Run these checks before a large batch of requests to the Claude Admin API for project tags. The feature is in beta, and each check heads off an error that would otherwise repeat across the batch.

**1. Prove that the endpoints answer.** List your tag keys using the exact Admin API key and headers that the batch will use. A `404` on this call means that the endpoints are unavailable to the request: the beta header `ce-project-tags-2026-10-09` (required every time) is missing, the key comes from a parent organization rather than the one holding the projects, or your organization has no access.

**2. Compare names and values.** Match each name in `tags` against a `key` from that listing, character for character. A mismatch returns `400` with `unknown_tag_key`. Check values against the rules for values too, since a violation returns `400` with `invalid_tag_value`.

**3. Inspect the IDs.** Remove any copied from a classic project's URL. An ID missing a prefix that the endpoint expects gets a `400` with no error code.

**4. Check size and syntax.** A malformed body or query parameter, too many tag keys in one request, or too many tags on one project also produces an uncoded `400`.

**5. Plan for single-item `404` errors.** These mean that the API can't find that project or tag key, so set the ID aside for checking. One exception applies: a project created moments ago can return `404` briefly. The SDK won't retry that, so your batch has to resend it. Leave every other project `404` unretried.